**Pairing session: moving a nightly evaluation run to Claude's Message Batches API**

Two engineers were looking at a TypeScript script that sends several thousand test prompts to `claude-opus-5-6` each evening, one Messages API call at a time.

*Priya:* Nobody reads these scores until morning. Why are we paying for instant replies?

*Tomás:* We don't have to. The Message Batches API accepts Messages API requests and works through them asynchronously, and every token used is charged at 50% of the standard price.

*Priya:* Would the scores be ready by nine?

*Tomás:* If we submit at six in the evening, very likely. Most batches are done within 1 hour. The upper bound is 24 hours, though, so the morning report has to cope with a run that is still in progress.

*Priya:* And if I'm away when it finishes?

*Tomás:* The results can be fetched for 29 days. That period starts when the batch is created, so a slow batch leaves a little less time after it finishes.

*Priya:* Some prompts include screenshots, others define tools, and we cache the long rubric.

*Tomás:* Vision, tools and caching all work in batch requests, along with most other Messages API features. Async tools are an exception: a batched request can't use the wait tool or put `status` on a `tool_result`. Any test that exercises those stays outside the batch.

*Priya:* The script turns on `stream` so I can watch the output scroll by.

*Tomás:* That line has to go. `stream`, `speed` and `fallbacks` can't be set on a request in a batch, and `max_tokens: 0` isn't allowed there either. I'll search our prompt configs for all four before we switch over.